To enter a new IP asset, a user is walked through its type, jurisdiction, number, dates, owner and business owner, and a custom rule is captured if the jurisdiction is not built in. To log a maintenance filing or fee payment, sync with the IP management system, or change an asset's status, a separate mode applies, in which Claude is told to enforce the consequential-action gate (explicit confirmation) ahead of marking a deadline `filed`. These are two modes of the portfolio skill in Anthropic's claude-for-legal ip-legal plugin:

```
/ip-legal:portfolio --add
/ip-legal:portfolio --update
```